`tool_references` is the list of discovered tools in a streamed Claude API response that uses the tool search tool. The stream pauses while the search runs, then a new `content_block_start` event delivers a `tool_search_tool_result` block. That block's `tool_use_id` repeats the `srvtoolu_...` ID of the search call, and its `content`, a `tool_search_tool_search_result`, holds the list:

```sse
event: content_block_start
data: {"type": "content_block_start", "index": 2, "content_block": {"type": "tool_search_tool_result", "tool_use_id": "srvtoolu_xyz789", "content": {"type": "tool_search_tool_search_result", "tool_references": [{"type": "tool_reference", "tool_name": "get_weather"}]}}}
```